A cloud engineer has a tidy habit: her egress proxy reads an internal routing header, then lowercases its value or drops it before forwarding. She now plans to put that proxy between the Claude apps gateway and Amazon Bedrock.

That cleanup step has to be switched off for this route. The routing header would come from the upstream's `headers:` map in `gateway.yaml`, which adds fixed headers to requests for one upstream and needs Claude Code v2.1.277 or later on all replicas. On an Amazon Bedrock or Claude Platform on AWS upstream that signs requests with AWS SigV4, those headers are part of the signature. Her proxy may read them, but it must forward them unchanged, neither rewritten nor removed. The provider will therefore receive them, which she should keep in mind when choosing what to put in the values.